A furniture maker's in-house lawyer learns that a rival sells a chair shaped much like one her company protected with a patent on its look. She types the patent number and a short description, hoping for a quick read.

The infringement-triage skill in the ip-legal plugin of Anthropic's claude-for-legal repository responds mostly with a request for materials and a frame for the analysis. The skill gives the reason: Claude cannot see the patent drawings or the accused product directly. It tells Claude to say, "I can't run the ordinary-observer test without seeing the patent figures and the accused product," and to ask her to paste or attach three things: the patent drawings (all figures, including any broken-line disclaimers), photos of the accused product from comparable angles, and any prior art designs she knows of. She starts it with `/ip-legal:infringement-triage`.